For an upcoming video course, a programming instructor plans to record her screen while working with Claude Code in the Claude desktop app. She wants the recordings to match her course palette and, if possible, to have something moving gently behind the chat. Which parts of the look can she control?

A mod, an add-on that changes what Claude Code does or how the Code tab looks, gives her three controls. It can set the Code tab's colors, pick light or dark mode, and put a backdrop behind the conversation, including an animated one. The animated backdrop covers her wish for movement, and the color setting covers her palette, provided that she runs Claude Code 2.1.324 or later. She requests the mod from Claude in a local Code tab session.